**Request counts for loading many values**

Adding 2,000 values to a project tag key's list means 2,000 requests, because each call adds one value. Updating many projects scales the same way, with one project named per request. All of this traffic to the Claude Admin API's beta project tag endpoints counts toward the organization's Admin API rate limit, which is the constraint to plan a bulk job around.